Bedtime stories in a children's reading app take a while to generate, and the Go backend only hands over a story once it is finished. The product team wants the reply delivered piece by piece.

Streaming does this: the Claude API sends the reply as a sequence of events. The Anthropic Go SDK opens a stream with `client.Messages.NewStreaming`, which takes a context and the same `anthropic.MessageNewParams` as an ordinary request.

```go
stream := client.Messages.NewStreaming(ctx, anthropic.MessageNewParams{
	Model:     anthropic.ModelClaudeOpus5_6,
	MaxTokens: 1024,
	Messages: []anthropic.MessageParam{
		anthropic.NewUserMessage(anthropic.NewTextBlock("Tell a story about a sleepy owl.")),
	},
})

for stream.Next() {
	event := stream.Current()
	fmt.Printf("%+v\n", event)
}

if stream.Err() != nil {
	panic(stream.Err())
}
```

`stream.Next()` drives the loop and `stream.Current()` returns the event at hand. The call returns only the stream, with no `err` beside it, so `stream.Err()` is checked after the loop to catch stream errors.